**`input["file_path"]` throws a TypeError on transcript tool calls**

*I've parsed `tool_use` blocks for ages as objects. On Compliance API local session transcripts it breaks.*

Here `input` is a JSON-encoded string, so decode it first. An assistant message carries the call like this:

```json
{
  "type": "tool_use",
  "id": "toolu_01AbCdEfGhIjKlMnOpQrSt",
  "name": "Read",
  "input": "{\"file_path\":\"tests/auth_test.py\"}",
  "truncated": false
}
```

The output shows up in a user message, as a `tool_result` block whose `tool_use_id` equals the call's `id`; use that to pair them. Both blocks sit inside entries of the response's `data` array. Each entry has type `compliance_local_session_message` and the fields `id`, `role`, `model`, `created_at`, `provenance`, and `content`. The endpoint is available only to Claude Enterprise organizations.